**Finding the result of a fallback credit redemption in a stream**

Code that streams a Claude API retry carrying a fallback credit token can read the redemption outcome at two points: the `message_start` event and the last `message_delta` event. What it reads applies to that one response and says nothing about other retries. Of the betas that return token fields on a refusal, only `fallback-credit-2026-07-01` provides this outcome. The object to look for is `usage.fallback_credit`.